A yarn shop's knitting assistant should quote the shop's own patterns, yet it wanders onto links that customers left in reviews, which the app's review lookup tool returns.

Three optional parameters on the web fetch tool in the Claude Messages API restrict which URLs get fetched. `allowed_domains` lists the only domains to fetch from. `blocked_domains` lists domains never to fetch from, such as `["private.example.com"]`, and cannot be combined with `allowed_domains`. `url_sources` can exclude URLs that appear only in client-side tool results, meaning output from tools the app itself runs. The shop uses the first and third:

```json
{
  "type": "web_fetch_20250910",
  "name": "web_fetch",
  "allowed_domains": ["example.com", "docs.example.com"],
  "url_sources": {"client_tool_results": {"type": "none"}}
}
```

Web fetch poses data exfiltration risks where untrusted input meets sensitive data, and `allowed_domains` and `url_sources` are among the suggested mitigations.